One successful question about camera availability convinced a film equipment rental developer that her update worked. The old and new containers linking Claude to the gear calendar were both running, though, so she can't tell which set answered.

During the no-gap Docker Compose change for an MCP tunnel in Claude Enterprise, either Compose project can take a call once the new tunnel client connects. The test therefore looks at the new project's own proxy log. She keeps making tool calls from Claude and checks, in the shell where `NEW` names the second project:

```bash
docker compose -p "${NEW:?}" logs mcp-proxy
```

She stops when the log shows `request completed` with status `200` or `202`. She may continue only if no call failed. After a failure, she runs `docker compose -p "${NEW:?}" down` and undoes or corrects the edit immediately.